The Inference hooks protocol, for Claude Enterprise organizations, defines the fields of a tool call frame but not the values a given tool arrives with. `tool_name`, `input` fields, and `tool_info` values can differ between Claude products and between conversations, and can change over time. An AI security server should therefore scan all of `input` for sensitive content, choose a verdict for calls that match no rule, and log the `tool_name` and `tool_info` values it receives for regular review.